**Who does the actual reviewing when claude-cookbooks' `review-pr` runs, and what gets checked?**

A subagent does it. The `review-pr` slash command in anthropics/claude-cookbooks instructs Claude to call the Task tool with `subagent_type: "code-reviewer"` and to hand that agent the diff and the changed files for a thorough review. According to the command, the code-reviewer agent analyzes five areas: code quality and best practices, potential bugs or issues, security concerns, performance considerations, and documentation and comments. This delegation is Step 3 of the command, after the pull request has been checked out and its details gathered, and before the finished review is shown to the user.